The chief technology officer of a furniture maker sees several ways to get Claude through AWS and cannot tell where to begin. Anthropic says many companies narrow the choice with two questions.

The first is who will work with Claude: developers building products, or employees doing everyday work. Claude on Amazon Bedrock and Claude Platform on AWS are described for developers, while Claude Enterprise in AWS Marketplace and Claude Desktop on Amazon Bedrock are described for employees. The second question is whether the company wants AWS or Anthropic to operate the service. Among the developer options, Claude on Amazon Bedrock is AWS's own service and Claude Platform on AWS is operated by Anthropic. Her first pick need not be exclusive, because customers can combine options as their needs change.